**Questions and answers: control and collaboration in the TouchDesigner plugin**

*What does a user hand over to Claude with this plugin?*
According to its listing in the Claude plugin marketplace, the TouchDesigner plugin gives Claude full control of whichever project the user allows. Claude both writes Python and runs it inside TouchDesigner.

*Where does that Python run, and what can it touch?*
It runs on the user's computer. The listing warns that it can reach the user's files, the network and other programs, so its effects are not confined to the TouchDesigner project.

*What has to be in place for the plugin to be used?*
An installed copy of TouchDesigner is required, and the tdmcp.tox component has to be running in it. The plugin itself includes Tdmcp, which also runs on the user's computer.

*Is the plugin only for having Claude build things?*
No. One of its six skills, td-colab, defines a collaborative mode. Its description addresses Claude directly: "you're a thinking partner in TouchDesigner, not a builder."

*When is td-colab supposed to be loaded?*
The description gives two occasions. One is when Claude is sliding into auto-building. The other is when the collaborative frame needs to be reset.

*Which skill applies when the user does want a build?*
For any build with multiple operators, td-build-planning is meant to be used before construction begins. It covers scouting networks, deciding operators, allocating positions and phasing work.